# How to install Enterprise Admin Console helper scripts for Claude Code in the terminal

These steps apply to organizations that manage Claude Code in the terminal from the Enterprise Admin Console. Claude Code can run two scripts configured there: the **Helper script** on the **Connection** page and the **OTLP headers helper script** on the **Telemetry & updates** page. It checks each one before running it, and the checks differ by platform.

## macOS and Linux

1. Begin the script with its interpreter's full path, for example `#!/bin/bash`. Do not use `#!/usr/bin/env`.
2. List everything the developer's account must be unable to change: the script, the interpreter on the `#!` line, each file that an argument names, and every folder above those files.
3. Lock all of them down. One way is root ownership with mode `755`:

   ```bash
   sudo chown root /opt/corp /opt/corp/bin /opt/corp/bin/corp-cred-helper
   sudo chmod 755 /opt/corp /opt/corp/bin /opt/corp/bin/corp-cred-helper
   ```

   Confirm the same for `/opt` and `/`, and for the interpreter and its folders.
4. Have developers run Claude Code from their own accounts. The script doesn't run when Claude Code runs as root.

## Windows

1. Place the script under `C:\Program Files`. The folder `C:\Program Files (x86)` is not a valid location.
2. Put any file that an argument names under `C:\Program Files` too.
3. Give the full path of each file.
4. Leave the folder's default permissions alone, because Claude Code checks only where the files are.

## What remains unchecked

On every platform, the checks stop at the items above. Claude Code does not examine programs that the script starts, nor code that the interpreter loads from the developer's folders.